`/km/kbs/{kbId}/articles` is a path in the Knowledge Management group of the Zoom Virtual Agent API, and it supports two operations. A GET request gets articles and carries the operation ID `GetArticles`. A POST request creates an article and carries the operation ID `CreateArticle`. The Virtual Agent reference in the partner-built Zoom plugin for Claude lists them as follows:

```
GET  /km/kbs/{kbId}/articles   GetArticles
POST /km/kbs/{kbId}/articles   CreateArticle
```